**Agentic context**

Agentic context is context that Claude decides to get before answering. Claude might, for example, use a search tool rather than reply from parametric memory (the knowledge baked into its weights during training) or from the context it already has. Claude makes this decision on every turn of a conversation, choosing between answering from what it knows and reaching outside itself for more.